**Q: What's the very first thing Claude is supposed to check before generating an image or video with the QuickDesign skill?**

Claude first checks which reference images the user actually uploaded. The QuickDesign skill, in the anthropics/claude-plugins-community repository, has a multi-reference pattern guide that closes with a checklist to run before generating. Its opening item reads: "What references did the user actually upload? (re-scan their messages)". Claude is told to go back through the user's messages and find the uploaded photos. The same guide lists a single-image edit, made when the user gave several product photos, as a common mistake. It says to check the uploads before drafting the prompt: if the user sent 3 product angles, use 3 product angles.